**Go and Java services calling Claude on Amazon Bedrock**

*A backend lead asks:* We have one service in Go and one in Java. Must I pass AWS keys by hand to each Anthropic SDK client?

No. Both SDKs can build a Bedrock client from the default AWS credential provider chain. In Go:

```go
client := anthropic.NewClient(
	bedrock.WithLoadDefaultConfig(context.Background()),
)
```

In Java:

```java
AnthropicClient client = AnthropicOkHttpClient.builder()
    .backend(BedrockBackend.fromEnv())
    .build();
```

To reach the global endpoint, pass a `global.`-prefixed model ID such as `global.anthropic.claude-opus-4-6-v1` when you create a message. Claude Opus 4.6 is among the models numbered 4.6 or lower, which don't support API version `2026-10-21` on Bedrock. The latest SDK sends that version by default and the request can fail with a 400, so use the last major SDK version before it and pin it.